**Worked Example: Handling an Aging Internet-Facing Service**

Consider a hypothetical team that inherits an old web service. It is reachable from the internet, it parses untrusted input, it was written before the company's current review practices, and its authors have left. Anthropic's guidance "Preparing your security program for AI-accelerated offense" applies to this case at several points.

**Is the service still used?** Anthropic recommends decommissioning unused systems and warns that legacy services with no clear owner are typically also unpatched. The team gives an AI model read access to the codebase and traffic logs. The model can list endpoints with no callers that have received no traffic, and can explain what removing each would affect. If the whole service proves unused, the team retires it.

**What should stay exposed?** Suppose some endpoints are live. The team sets network ingress to default-deny and cuts the API surface area to what is actually required.

**How urgent is a vulnerability scan?** Anthropic ranks code for AI scanning by exposure, putting first any code that parses untrusted input, enforces an authentication or authorization decision, or is reachable from the internet. This service meets at least two of those criteria. It also fits the description of legacy code, which often has the least recent scrutiny and offers the most to gain from a fresh pass. The team moves it to the front of the queue.

**What should the team plan for afterward?** Static application security testing (SAST) is the comparison that Anthropic uses. A well-structured model scan of older code typically yields fewer findings than a SAST rollout, yet a higher share of them are real. The team therefore reserves engineering time for remediation.